An independent architect wants to ask Claude about her invoices and tax paperwork, and she checks which of those records it could reach. Belvo MCP, a connector in the Claude marketplace that lets Claude use a person's own financial information, includes six fiscal tools. A tool is a named function that the connector offers, and each name in this group begins with `fiscal_list_`:

- `fiscal_list_financial_statements`
- `fiscal_list_invoices`
- `fiscal_list_tax_compliance_status`
- `fiscal_list_tax_retentions`
- `fiscal_list_tax_returns`
- `fiscal_list_tax_status`

The names refer to financial statements, invoices, tax compliance status, tax retentions, tax returns and tax status. Tax compliance status and tax status are separate tools. To ask about these records, the architect adds Belvo as a connector and links her first source. According to Belvo's listing, Belvo reads data but never moves money or changes accounts.